Someone who wants Claude to act on everyday websites, signed in as themselves and with their own access rights, needs Claude working inside the browser. The product for that is a browser extension called Claude in Chrome. It has two requirements: a paid plan and the Chrome web browser. Once it is in use, the logins, permissions and context that Claude acts with are the user's.